**When the same MCP event arrives on two subscriptions**

Picture one subscription for "messages in this channel" and another for "messages from this person". A message that fits both is delivered to both with an identical ID, and neither copy counts as a duplicate. SEP-3415, the Model Context Protocol (MCP) Events extension (Final, created 2026-10-05), confines client-side deduplication to one subscription, meaning one pairing of `name` and `arguments`, whether poll, push or webhook delivers it. Within that scope, such as polls repeated after a crash and restart, the client detects repeats by comparing `eventId`.